**The "Cross-region inference" page in the AWS Bedrock console**

"Cross-region inference" is the area of the AWS Bedrock console that lists inference profiles, with a copy button beside each profile ID. An inference profile routes a request to an AWS region that hosts the chosen model. When calling Claude on Amazon Bedrock through a profile, copy the ID for your model from this page rather than taking the model ID shown on the main model catalog page.